Priya leads engineering at a logistics company on Claude for Enterprise. A new hire asks her a simple question during onboarding: after Claude Code answers in the terminal, does Anthropic keep the prompt and the reply, and can a company arrange for it not to?

The arrangement that does this is Zero Data Retention (ZDR) for Claude Code. With ZDR enabled, the prompts and model responses from Claude Code sessions are processed in real time, and Anthropic does not store them once the response has been returned. One exception applies: Anthropic may keep data where that is needed to comply with law or combat misuse.

ZDR is offered to qualified accounts on Claude for Enterprise, and Anthropic has to enable it separately. Priya can learn whether her company qualifies by asking Anthropic sales or her Anthropic account team.